Someone asks what the context window of a particular Claude model is, and a table of models happens to be open on the screen. That table is a cached copy, so it is the wrong place to get a live answer. The same is true if the question is about the output token limit or about whether the model handles vision, thinking or effort. Live answers to all of these come from querying the Claude Models API, through an Anthropic SDK or over raw HTTP.